**What `SessionStore` covers**

`SessionStore`, the Claude Agent SDK's adapter for copying session data to durable storage, handles transcripts and nothing else. It does not mirror `CLAUDE.md` memory files, and it does not mirror the other artifacts in a session's working directory. Those files live on the container's filesystem by default, where they do not survive a restart, a scale-down, or a move to another node. To keep them, mount a shared volume or sync them separately from the store.